An event-registration assistant asks Claude to fill in sign-up forms. One day the click on a field fails, the application carries on typing anyway, and the attendee's name lands in the wrong place.

The browser use tool (`browser_toolset_20260801`) on the Claude API has a halt rule for turns with several calls. The failed call gets a `tool_result` with `is_error: true` and a text description of the problem. Every later block in that turn is skipped, since Claude planned those calls on the assumption that the earlier ones succeeded. Skipped blocks still need answers, each with `is_error: true` and this exact text:

```json
{
  "type": "tool_result",
  "tool_use_id": "toolu_01Ez4kLb1nQ2vXo8sJ9pWm3c",
  "toolset_name": "browser",
  "content": "Not executed: an earlier action in this turn failed.",
  "is_error": true
}
```

For a failed `left_click` followed by `type` and `key`, both later calls receive that text.